**New to this: how should I organize the files that the initiating-coverage skill produces?**

Anthropic's initiating-coverage skill, from the equity-research plugin in the financial-services GitHub repository, recommends one project folder with a subfolder for each of its five tasks:

```
ProjectFolder/
├── Task1_Research/
│   └── [Company]_Research_Document.md
├── Task2_Model/
│   └── [Company]_Financial_Model.xlsx
├── Task3_Valuation/
│   └── [Company]_Valuation_Analysis.pdf
├── Task4_Charts/
│   ├── chart_01.png
│   └── ... (25-35 files)
└── Task5_Report/
    └── [Company]_Initiation_Report.docx
```

`[Company]` is a placeholder for the name of the company being covered. In this layout the research is a markdown document, the financial model is an Excel workbook, the valuation analysis is a PDF, the charts folder holds 25–35 files, and the final initiation report is a Word document. The skill presents it as a recommended structure for use during the workflow.